**Q: I've searched my whole disk for the `SKILL.md` behind `/code-review` so I can add our team's conventions. Where does Claude Code hide it?**

You won't find one, because the file doesn't exist. `/code-review` is a bundled skill, meaning its instructions are built into Claude Code itself. Nothing on disk can be opened or edited to change them.

For team conventions, use a `REVIEW.md` file. Write your project rules there and reviews have them to follow. To check a `REVIEW.md` change before merging it, run `/eval-builder`.

If rules aren't enough, two larger options exist: write a project or personal skill named `code-review` to replace the command, or build a separate reviewer as a subagent or a skill.